**Pacing repeat attempts during a rate limit or outage**

During rate limiting or an outage at `auth.claude.com`, a pushed authorization request (PAR) or code exchange in Claude Platform OAuth (beta) can fail with `429` or a `5xx` status and no string `error`. The retry logic built into your HTTP library might never fire here, so write the loop yourself and back off between attempts. The shortest acceptable wait is whatever the `retry-after` header gives, when there is one. Exclude `501` from the loop, and send failed refreshes to refresh-failure handling instead.